Tracking developer activity in Claude Code across an entire organization, along with usage and productivity metrics, takes one endpoint on the Claude API. An administrator holding Admin API credentials sends requests to the host `api.anthropic.com` and names the day of interest in a `starting_at` query parameter. The path is `/v1/organizations/usage_report/claude_code`, and it belongs to the Claude Code Analytics Admin API.